The `id` field in the response of the Claude API's Remove User endpoint (`DELETE /v1/organizations/users/{user_id}`) contains the ID of the User, but it is deprecated. Its replacement is `user_id`, which sits in the same response object. Because `id` always has the same value as `user_id`, switching from one field to the other does not change the ID that the code reads.